**Q: If Claude Opus 5.5 won't let me force a tool, how do I still get well-formed arguments for my `create_ticket` tool?**

Set `tool_choice` to `auto`, name the tool in the prompt, and add `strict: true` so the arguments are valid against the tool's schema:

```json
"tool_choice": {"type": "auto"},
"messages": [{"role": "user", "content": "Use the create_ticket tool to file this bug."}]
```

Structured outputs are the other option. The forcing modes, `tool_choice` of type `any` or `tool`, return a 400 from the Claude API on Claude Opus 5.5 and Claude Opus 5.6, Claude Sonnet 5.5 and Claude Sonnet 5.6, Claude Fable 5.1 and Claude Fable 5.2, and Claude Mythos 5.1 and Claude Mythos 5.2.